**Remote host or local computer: placing managed settings for Desktop's SSH sessions**

Pre-configured connections, host restrictions, saved-password controls and the switch that turns off on-device Code sessions are all read by Claude Desktop on the user's own computer. Their keys are `sshConfigs`, `sshHostAllowlist`, `disableSshSavedPasswords` and `disableDesktopLocalSessions`, in that order. Claude Code running on the remote machine takes its managed settings file from that remote host instead, except when a higher-ranked source has priority. This split applies to Claude Desktop's SSH sessions.